Adaptive thinking on Claude Platform has Claude weigh two things about a request: the complexity of the input, and whether reasoning would make the answer better. The outcome varies widely. A factual question may produce no thinking block (the part of a response that carries reasoning), while a multistep problem produces a long one. One test at the default effort level showed the spread: asking about a capital city used 0–6 thinking tokens, and a pricing problem with two options used 90–163.